**The `--purge` flag of `claude-science uninstall`**

On Windows, `--purge` turns an uninstall of the closed Claude Science desktop app into a permanent deletion of data:

```bash
claude-science uninstall --purge
```

The command removes the app and deletes projects, artifacts and conversation history, along with everything else in the same folder, including files you put there yourself. Nothing goes to the Recycle Bin. Omitting `--purge` keeps your work.